Every week, game developer Mateo runs out of allowance in Claude Code before his sprint ends, and his workaround is to stop coding and wait it out. His studio connects through a Claude apps gateway, and the lowercase `spend limit reached` message that he sees refers to a spend cap set by the gateway operator.

Waiting makes sense when the message names a reset and the block is a rare event. In three cases the right step is to ask the gateway operator to raise the cap: when the message shows no reset time or date, when requests are still blocked after the reset time or date has passed, and when the cap is hit routinely. Mateo's weekly pattern is the third case, so he should take it to the studio's gateway operator.